Leaving out the prompt in a non-interactive Claude Code run works in only two situations. One is resuming a session with a deferred tool call. The other is a `SessionStart` hook that returns a first user message through the `initialUserMessage` field:

```json
{
  "hookSpecificOutput": {
    "hookEventName": "SessionStart",
    "initialUserMessage": "your first message"
  }
}
```

In every other case, beginning or continuing a conversation needs a prompt, either piped on stdin or given as a command-line argument, whenever you use `-p`.